Two weeks after stopping Anthropic's feature announcements for her university lab's Claude Enterprise organization, Dr. Okafor, an Owner, still finds them in her own inbox. Her lab coordinator, whose custom role includes Owner access, gets none. She suspects the change only half worked.

Both results are expected. **Email updates from Anthropic**, the Enterprise plan setting that turns emails about new features, tips, and occasional offers on or off for members, doesn't affect updates sent to Owners and Primary Owners. Dr. Okafor therefore keeps receiving them. Members with a custom role are treated differently: the setting affects them even if the role includes Owner access, which is why the coordinator's emails stopped.

The setting also leaves alone the emails sent to Owners, Primary Owners, and admins about running the organization, so those continue to arrive while it is off.